**Why the init message lists `Task` (Python Agent SDK)**

Inspecting the `tools` list of the init `SystemMessage` in the Python Agent SDK shows an entry named `Task`. That spelling is kept for backward compatibility: it is the former name of the built-in Claude Code tool that starts a new agent to work through a complex, multi-step job autonomously. The old name continues to work as an alias, provided the session has the tool available. The tool's present name is `Agent`.